Every night a job at Marek's company has Claude Code run the project build. Nobody is awake to answer questions, and he wants anything that would need his approval refused outright.

That behavior is the `dontAsk` permission mode, which auto-denies every call that would otherwise prompt. File reads in the working directories and other actions needing no approval still run, and so do tools pre-approved through `/permissions` or `permissions.allow` rules. Marek pre-approves the build in a settings file:

```json
{
  "permissions": {
    "allow": ["Bash(npm run build)"]
  }
}
```

Two exceptions matter to him. In some setups, a mod he installed can still approve some of the calls that `dontAsk` would deny. `AskUserQuestion` and some other calls are denied in this mode even if he has allowed them.